While debugging a firewall rule, a network engineer named Olu sets up a loop that checks his company's trace collector from the Claude API every two seconds. Some of the checks come back with status 429.

The loop calls the test endpoint of the Claude API's beta Telemetry Destinations, which sends one span named `anthropic.test` to a registered OpenTelemetry destination:

```
POST /v1/organizations/telemetry_destinations/{destination_id}/test
```

Callers should wait 10 seconds between tests of one destination. A request that comes sooner may be answered with status 429, which matches what Olu sees at a two-second interval. The fix is to lengthen the pause in his loop so that 10 seconds pass between one test of that destination and the next.